`CMA_STORE__CREDENTIALS_ENCRYPTION_KEYS_RETIRING` takes a different value for each kind of recovery when self-hosted Claude Managed Agents logs `sealed under a different encryption key`. For a redeploy of the old release, copy the value that the new release uses, if it has one. For a restore, enter the encryption key that the server had at the time of the backup. Its companion, `CMA_STORE__CREDENTIALS_ENCRYPTION_KEY`, gets your newest encryption key in both cases.